# Deployment memo: refusal fallback on cloud platforms

**Subject:** running the Claude SDK's client-side refusal fallback middleware outside the Claude API.

**What it is.** The middleware lives in the SDK. When a response has `stop_reason: "refusal"`, in any category, it retries the request on models from a fallback list that the developer supplies.

**Where it's offered.** The status is beta everywhere: the Claude API, Amazon Bedrock, Amazon Bedrock (bedrock-runtime), Claude Platform on AWS, Claude Models on Google Cloud (both Anthropic managed and Google managed), and Microsoft Foundry.

**Supported models.** `claude-fable-5-2`, `claude-mythos-5-2`, `claude-fable-5-1`, `claude-mythos-5-1`, `claude-fable-5`, `claude-mythos-5`, `claude-opus-5-6`, `claude-opus-5-5`, `claude-opus-5`, `claude-sonnet-5-6`, `claude-sonnet-5-5` and `claude-haiku-5-5`.

**Registration.** A cloud platform's client rewrites requests, and the fallback middleware needs the request before that happens, so it should be registered on the client. Order matters for other middleware too, because a retry passes through only what is registered after the fallback middleware.

**Calls that qualify.** Create a Message calls through the beta namespace are handled, with or without streaming. Anything else goes through untouched. An error on the first request is no trigger for fallback and returns as it normally would.

**Gaps to plan for.**

- A PHP service on Amazon Bedrock (`bedrock-mantle`) or Microsoft Foundry needs its own retry code, because those two PHP clients have no beta namespace.
- A Rust service has no middleware to register, since the Rust SDK doesn't include it.
- Scripts built on the `ant` CLI don't have it either.